When a hostname in the `doctor` output of a Claude Enterprise MCP tunnel client lacks a `path` line that names the forward proxy, the forward proxy check has failed. Stop and correct two things before applying the change and rerunning the command. Delete any `NO_PROXY` entry that matches the hostname, and give the tunnel client the forward proxy's address, which on Helm belongs under `tunnel.client.extraEnv`.